**Q: Can a single workspace env var feed both the AWS client and the Google Cloud client in PHP? I'd like one line in our deploy config.**

Plan on two lines, since each client has its own variable. In the Anthropic PHP SDK, `Anthropic\Aws\Client` (Claude Platform on AWS) pairs with `ANTHROPIC_AWS_WORKSPACE_ID`, and `Anthropic\GoogleCloud\Client` (Claude Models on Google Cloud, Anthropic managed) pairs with `ANTHROPIC_GOOGLE_CLOUD_WORKSPACE_ID`. What the two share is the constructor argument, `workspaceId:`, which you can pass instead of setting a variable:

```php
$aws = new Anthropic\Aws\Client(workspaceId: $awsWorkspaceId);
$gcp = new Anthropic\GoogleCloud\Client(workspaceId: $gcpWorkspaceId);
```

Both clients are in beta. The first needs `aws/aws-sdk-php` installed, and the second needs `google/auth`.